On an internal HR dashboard, the loading wheel sits motionless whenever Claude is preparing to call one of the company's functions. Staff assume the page has crashed and hit refresh. Daniel, the front-end engineer who maintains it, has considered adding a fake progress bar.

Streaming tool calls is the topic that addresses this. Claude Academy's course "Tool use with the Messages API" offers it as the way to avoid frozen loading spinners, in a lesson titled "Streaming tool calls: No more frozen spinners". Daniel can reach it at academy.claude.com under the course group "Parallel and streamed tool calls", where it follows "Parallel tool calling: Cut the latency". Of those two, the streaming lesson is the one aimed at his stuck spinner.